A `content_block_start` event announces each new content block in a Claude Messages API stream, and it is how a web search call begins. For a search, the event's `content_block` has `"type":"server_tool_use"`, `"name":"web_search"`, an `id` and an `input` object that is still empty. This event comes from an example `claude-opus-5-6` stream:

```sse
event: content_block_start
data: {"type":"content_block_start","index":1,"content_block":{"type":"server_tool_use","id":"srvtoolu_014hJH82Qum7Td6UV8gDXThB","name":"web_search","input":{}}}
```

The search query is absent at this point because it is delivered in the delta events that follow.